An operations manager at a hardware wholesaler would like an assistant to propose reorders and price changes, but he doesn't want a rejected reorder to come back or an oversized price move to slip through.

The merchant flows `inventory-operations` and `pricing-promotions` do this work, and the `/add-commerce-flow` command of the commerce-builder Claude Code plugin, from anthropics/commerce-agents, gives two behaviors to pin in eval cases for each. For `inventory-operations`, a restock is staged with a quantity, and a discarded change stays discarded. For `pricing-promotions`, a move past the cap is refused with the cap named, and a staging turn never calls `apply_change`. Staging is done by tools such as `stage_inventory_action`, `stage_price_update` and `stage_promotion`. Since the cap case is a refusal, the command also requires a paired case that the agent must serve.